The AWS credentials that Claude Desktop on 3P with Amazon Bedrock obtains through in-app AWS sign-in are short-lived, so they can approach expiry while a session is still running. The user sees no prompt for this renewal. An expiry check runs before each turn, and credentials that are close to expiring get replaced by trading in the IAM Identity Center token that the app has stored. This behavior is the mid-session credential refresh.